**Operating-system limits on where Bash commands write in Claude Code**

When you want write limits that don't depend on Claude Code spotting a dangerous `rm` or `rmdir`, the enforcement has to come from the operating system. Claude Code's sandboxing provides that: the operating system restricts the paths Bash commands can write to, including for commands that the critical-path check (its guard on directories like the filesystem root and your home directory) never recognizes. Your working directory stays deletable by sandboxed commands even so.